Screening for new ideas, tracking catalysts, and producing initiating coverage reports or earnings updates are handled in Cowork, a mode of the Claude Desktop app, by one add-on from the financial services plugin set. An analyst installs the financial analysis core plugin first and then adds the plugin for this work, which is named equity research. The reports that it generates should go to a qualified professional for review before they feed a decision.